`betaZodTool` pairs a Zod input schema with a handler function to form a tool for Claude in TypeScript. It is a beta helper imported from `@anthropic-ai/sdk/helpers/beta/zod` and used together with `z` from `zod`. `inputSchema` takes a Zod object, and the async `run` function is given the validated input and returns the tool result. The finished tool is listed in the `tools` array of `client.beta.messages.toolRunner`.

```typescript
import { betaZodTool } from "@anthropic-ai/sdk/helpers/beta/zod";
import { z } from "zod";

const getWeather = betaZodTool({
  name: "get_weather",
  description: "Get current weather for a location",
  inputSchema: z.object({
    location: z.string().describe("City and state, e.g., San Francisco, CA"),
  }),
  run: async ({ location }) => `72°F and sunny in ${location}`,
});
```